**Inspecting a dynamic app's DOM too early**

On a dynamic web app, a script can look at the DOM too soon, before the JavaScript has executed. Anthropic's webapp-testing skill, in the anthropics/skills repository, singles this out under the heading "Common Pitfall". Its remedy is a matter of order: a Playwright script waits first and inspects afterwards. The wait is for the `networkidle` load state, written as follows.

```python
page.wait_for_load_state('networkidle')
```